`POST /v1/deployments?beta=true`, or `ant beta:deployments create`, creates a scheduled deployment in Claude Managed Agents. The body holds `name`, `agent`, `environment_id`, `initial_events` (the kickoff events) and `schedule`, and the response includes `schedule.upcoming_runs_at`. Optional fields are `vault_ids`, memory, file or GitHub `resources`, and `budget`, which has the same shape as a session budget and applies to each run separately.

```
{
  "name": "<human name>",
  "agent": "<AGENT_ID>",
  "environment_id": "<ENV_ID>",
  "initial_events": [ <kickoff event(s)> ],
  "schedule": {"type": "cron", "expression": "0 7 * * 1", "timezone": "America/Los_Angeles"}
}
```